**Q: How do I get Claude Design to use our actual components instead of generic ones?**

Import your design system, meaning the components and brand elements your company builds with. Claude Design accepts one or several design systems, and they can come from a GitHub repo, design files, your local codebase, or raw uploads.

Once a system is in, Claude builds with those real components. It also checks its output against the design system and makes corrections before you see the result. Anthropic describes the intended outcome on the Claude Design product page: "The output looks like your company, not a template."